A coding assistant holds very long sessions, so its developer uses compaction at a token threshold in the Claude Messages API. In one session, a full test suite is still running in the background when a `compaction` block appears, and the developer wonders whether to carry on with the message thread.

The test run is an async tool call, and its outcome will arrive later as a late result. When such a call is still running at a `compaction` block, the conversation should be sent without `thread`. A thread that starts at a `compaction` block is also one where a late result is expected to return a 404 error with the code `thread_not_found`.

The assistant switches to requests that omit `thread`. It keeps the messages before the `compaction` block so the test call can still accept results, and keeps them even after that call ends.